# How path variables reach each part of a Claude Code plugin

A Claude Code plugin refers to locations through three path variables: `${CLAUDE_PLUGIN_ROOT}` for the plugin's installed version, `${CLAUDE_PLUGIN_DATA}` for its data directory that survives updates, and `${CLAUDE_PROJECT_DIR}` for the project root. A value can arrive in two ways. Claude Code can substitute a `${...}` reference inline in a configuration field, or it can export the variable into the environment of the process it starts. Each component type supports a different combination.

Hook commands get both. References resolve anywhere in `command` and `args`, and the hook process has all three path variables in its environment, along with `CLAUDE_PLUGIN_OPTION_<KEY>` for the plugin's `userConfig` options.

MCP `stdio` servers and LSP servers also get both. A `stdio` server resolves references in `command`, `args`, and `env`. An LSP server resolves them in those same three fields and in `workspaceFolder`. Each of these processes receives `CLAUDE_PLUGIN_ROOT`, `CLAUDE_PLUGIN_DATA`, and `CLAUDE_PROJECT_DIR`. For MCP `http`, `sse`, and `ws` servers, the fields that resolve are `url`, `headers`, and `headersHelper`.

Monitor commands get substitution only. A reference works anywhere in `command`, but nothing is exported to the monitor process.

Skill, command, and agent content also relies on substitution: a reference anywhere in the Markdown body is replaced with the path when Claude Code loads that content. This matters because commands that Claude runs through the Bash tool don't have these variables in their environment, whether they run in the main session or in a subagent.